# How to compare two levels of context in claude.ai

This exercise comes from the Claude Academy course AI Fluency for Scientists (beta). It uses a literature review to show how context changes Claude's output. Context is whatever Claude reads before replying, namely your message, the rest of the chat and any files you attach.

**1. Open claude.ai in two browser tabs.** Both tabs get the same question, and the second gets more context.

**2. Send the plain prompt in the first tab.**

```text
Search for credible sources that show how people have used AI to transform how they work.

Give me a table: what they did, what evidence there is that it worked, and a link.
```

**3. Fill in the blanks of this template in the second tab.**

```text
I'm a [your role] and my work focuses on [your research area]. Search for credible sources that show how people have used AI to transform how they work. I want peer-reviewed studies and reports from serious institutions, not blog posts or marketing.

Give me a table: what they did, what evidence there is that it worked, and a link.
```

**4. Check your opening sentence before sending.** A well-sized one states the question, the model system (the biological material studied) and the method. The course's example reads: "I'm a postdoc in an academic lab and my work focuses on why breast tumors stop responding to hormone therapy, using patient-derived organoids and live imaging." From that description Claude can judge relevance and can still turn up something the postdoc wouldn't have searched for.

**5. Send the second prompt.** Once both tabs have finished, place them side by side and compare the two answers.